Shares can outlast the membership of the person who made them. If someone exits a Claude organization, whether by leaving or by being removed, while their chats, projects, plugins or skills are still shared and the shares are kept, the Compliance API activity feed records it. The departed member is identified by tagged ID in `user_id`. Look for the type `org_user_shares_retained` in the results of GET `/v1/compliance/activities`.